An economics student meets his supervisor tomorrow and wants the literature map from his Claude conversation on one of his slides. Claude drew it inline from his attached papers on minimum wage effects, clustering them by claim with tension lines where the camps disagree. He is about to rebuild the boxes and lines by hand in his presentation software.

He can skip that work. Hovering over a literature map that Claude has drawn inline shows options to copy an image of it, so he moves the pointer over the map, copies the image and pastes it into the slide.

If he also wants to keep revising the map as the review continues, he can ask Claude to turn it into an artifact. That keeps it live, so he can add a paper later and redraw without re-uploading the others.